**First step in evaluating /code-review on a repository**

To begin testing Claude Code's `/code-review` command against a project's earlier bugs, a developer works from the root of the repository, its top-level directory. Anthropic's instructions of December 14, 2026 give that location as the place to start. The command to enter there is the beta eval tool:

```
/eval-builder
```